**`approve message from` in agent view (Claude Code v2.1.257)**

`approve message from` is the text that a background session's `Needs input` row shows when the session is holding a cross-session message, one sent by another session, for the user's approval. Claude Code v2.1.257 added it, along with the sender's address and the name the sender claims. Earlier, the row moved to `Needs input` but kept its previous text, so nothing in `claude agents` named the waiting message or its sender. The `claude agents` command opens agent view, Claude Code's research-preview screen for background sessions.